An event-planning firm requests venue quotes all day. Staff fill in web forms, read availability pages and compare offers across several tabs. The developer's first plan is to give Claude a whole virtual desktop, although no step ever leaves a webpage.

On Claude Platform, the browser use tool is a closer fit than the computer use tool, which operates a full desktop, whenever the whole task occurs inside webpages: filling forms, reading page content or working across tabs. The firm's application drives a browser that it controls and returns screenshots or page state to Claude, which decides what to call next. The developer declares it in the Claude API request:

```json
{
  "tools": [{ "type": "browser_toolset_20260801" }]
}
```

Computer use would be the choice if the workflow needed GUI interaction beyond the browser, such as steps across several desktop apps.